**Append-only history in the Anthropic Python SDK**

Append-only history is the practice of extending the `messages` array at its end and leaving existing entries alone. With Claude Fable 5.1, each assistant turn returns to the Claude API exactly as it was received, thinking blocks included. In Python, that means appending the whole `response.content`:

```python
messages.append({"role": "assistant", "content": response.content})
messages.append({"role": "user", "content": tool_results})
```

Here `tool_results` is the list of `tool_result` blocks for the next user turn. Earlier turns are not edited between requests, because a thinking block passes the API's prefix check only while everything before it is unchanged.